Two thin, read-only subagents sharing 3 tools in total can be folded into the main agent in a single change, and that was the plan for `orders` and `shipping` as `v2`. The `account` subagent was due to be folded next as `v3`. Last came `v4`, in which `diagnostics` is called as a tool returning a structured result. All three were queued after the returns fold and set to be measured against whichever variant was last kept, in the worklist of the 2026-10-08 support-desk example plan from Anthropic's single-agent-loop-kit.